Before counting on an automatic second try after Claude declines a request (`stop_reason: "refusal"`), check which Anthropic SDK client path sends the call. The resend to a fallback model applies to the beta Messages client. A Java developer uses `client.beta().messages()`, a PHP developer `$client->beta->messages`, and Go or C# code `client.Beta.Messages`; the Python form is `client.beta.messages`. Declined requests on that path are handled by the refusal-fallback middleware, provided you have registered it. With streaming, a refusal may still come back without a resend.